`anthropic-java-mcp` carries a Java version requirement of its own. The artifact is the add-on that supplies client-side MCP helpers for the Anthropic Java SDK, and the Java version it needs is given in the "Client-side MCP helpers" guide. The statement that the SDK requires Java 8 or later is made for the core library, `anthropic-java`, so the add-on's requirement has to be looked up separately.